**Q: Is there something like a dropdown for Claude Code mods? I want users to choose an output format, and I need to know what my code gets back.**

Yes, the `Select` element lets the user pick one of several options. It runs `onSelect` with the picked option's `value`, so choosing HTML below passes `'html'`, not the label:

```javascript
let picked = 'md'

Select({
  key: 'format',
  label: 'Format',
  value: picked,
  options: [
    { value: 'md', label: 'Markdown' },
    { value: 'html', label: 'HTML' },
    { value: 'txt', label: 'Plain text' },
  ],
  onSelect: (value) => {
    picked = value
  },
})
```

The variable `picked` keeps the choice and is passed back in as the `value` prop. Declare it at the top of your module, outside the `ui.render` handler, and return the `Select` from inside that handler.